To point a Claude Code plugin at one Model Context Protocol (MCP) server in development and another in production, write the address as an environment variable, such as `"url": "${API_URL}"`, and assign it differently per environment. The plugin-dev server types reference illustrates this with `http://localhost:8080/mcp` as the dev value and `https://api.example.com/mcp` as the prod value, and it names the technique conditional configuration.